**Q: Only Owners can switch Claude Tag on for a Slack channel, right? So handing out the admin permission widely is harmless?**

No. A Claude Tag admin, meaning a member whose custom role includes the `Claude Tag Admin` permission, can change the enable switches on individual workspaces and channels. The same person can also change `Enable Claude Tag in Slack`. These per-scope switches are an Enterprise-plan capability.

This matters if your Slack workspace handles protected health information (PHI) and you run Claude Tag as an allowlist of approved channels. Anyone holding the permission can switch another channel on, so give `Claude Tag Admin` only to people you trust to approve a channel as PHI-free.